For a web application that Claude will operate through screenshots, a display of 1280x800 or 1366x768 is the suggested choice. Ordinary desktop work calls for 1024x768 or 1280x720 instead. Going past 1920x1080 risks performance issues, and choosing a higher resolution obliges the application to scale click coordinates accurately. These sizes are the recommendations for the screen that Claude controls with the computer use tool on Claude Platform.